`agents` and `skills` are per-item arrays on `SDKContextUsage`, the TypeScript Agent SDK's structured `/context` report (exported since v0.3.232). `agents` covers each custom subagent definition with `agent_type`, `tokens` and a `source` such as `projectSettings`, `userSettings` or `plugin`; built-in subagents aren't listed. `skills` covers each skill in the skill listing with `name`, `source`, `tokens` and, for plugin skills, `plugin_name`. The `skills` field is absent when no skills contribute tokens.

```typescript
agents: { agent_type: string; source: string; tokens: number }[];
skills?: { name: string; source: string; plugin_name?: string; tokens: number }[];
```